**Q: Which registry does registry-browser come with by default?**

The registry-browser skill of the Legal Builder Hub plugin, in Anthropic's anthropics/claude-for-legal repository, lists lpm-skills as its default registry. That registry holds 14 legal project management skills. The skill describes them as practice-agnostic, meaning they aren't tied to one area of legal practice, and calls lpm-skills a good starting point. It is the only registry named in the defaults list, which leaves space for others to be added as the ecosystem grows. You can also add a registry yourself by giving the skill its URL.